A field-inspection app generates long reports with Claude. Its developer already relies on Resumable Messages and now wants refused requests to move to another model without writing retry code.

The ready-made option for those retries is client-side fallback, a beta SDK middleware that sends a refused Claude Messages API request to the next model in a list. It can't be combined with Resumable Messages. The restriction covers two cases: having `resumption` turned on, and using the automatic resume in the SDK helpers.

Because the middleware is set once on the client and covers every request that the client sends, the developer has to choose for the report calls. To use the middleware, those calls must run without `resumption` and without automatic resume. To keep resuming, she sends them from a client without the middleware.